Hana is a freelance copywriter who drifted into using AI without ever choosing how. Some generated phrases end up in delivered copy, others do not, and she could not list every point where AI enters her week. She is looking for training that covers exactly this and wants to know what she would get from it.

The Claude Academy lesson "AI roles as Delegation outcomes," Lesson 7 of the course "AI Fluency for Creative Work," sets three goals. A learner finishes able to distinguish five common Delegation decision outcomes, which are No AI, Consultant, Tool Builder, Co-Creator and Medium. The learner can also decide more intentionally whether AI-generated material appears in the final work the audience encounters. Third, the learner can map their own AI touchpoints to the roles those touchpoints occupy. The second and third goals match Hana's two complaints directly.